**Three agent projects and their sandbox providers**

Design work, workflow engineering and financial analysis were the uses shown in Anthropic's May 19, 2026 customer examples for Claude Managed Agents. For on-brand production UI and marketing design, with tighter observability and control on Cloudflare, the internal tool under construction was Amplitude's Design Agent. Autonomously building, testing and monitoring workflows on Daytona was the job of Sculptor, Clay's GTM engineering agent. Secure handling of proprietary data on Vercel Sandbox was the aim of an analyst agent being built by Rogo, an AI platform for institutional finance.